A library's catalog system, written in Java, is adding short book blurbs from Claude. Everything else runs on AWS, so the developer needs the Java client to talk to Amazon Bedrock using the credentials already configured.

In Anthropic's Java SDK, this is done by giving the client builder a Bedrock backend. `BedrockBackend.fromEnv()` uses the default AWS credential provider chain, and `AnthropicOkHttpClient.builder().backend(...)` attaches it:

```java
import com.anthropic.bedrock.backends.BedrockBackend;
import com.anthropic.client.AnthropicClient;
import com.anthropic.client.okhttp.AnthropicOkHttpClient;
import com.anthropic.models.messages.Message;
import com.anthropic.models.messages.MessageCreateParams;

void main() {
    AnthropicClient client = AnthropicOkHttpClient.builder()
        .backend(BedrockBackend.fromEnv())
        .build();

    Message message = client.messages().create(
        MessageCreateParams.builder()
            .model("global.anthropic.claude-opus-4-6-v1")
            .maxTokens(256)
            .addUserMessage("Hello, world")
            .build()
    );

    IO.println(message.content());
}
```

This request targets Claude Opus 4.6. The latest SDK sends API version `2026-10-21` by default, which models numbered 4.6 or lower don't support on Bedrock, so the build pins an SDK version from before that change.